**A missing or mistyped broker redirect URI**

Each platform on which Claude Desktop on 3P signs in through the operating system's Microsoft Entra broker needs its broker redirect URI in the Entra app registration, matching the required value exactly. The place to add it or fix it is **Authentication → Mobile and desktop applications**. When the URI is absent or differs from that value, the sign-in shows `AADSTS50011` or `AADSTS900971`.